Four headings structure the project documentation that one plugin-dev example asks Claude to produce for a code file: Overview, API Documentation, Usage Examples and Implementation Notes. The API part calls for function or method signatures, parameter and return types, and the exceptions thrown, while the last part calls for algorithm complexity, performance considerations and known limitations. Output is formatted as Markdown. The Claude Code slash command is `/document`, saved as `.claude/commands/document.md` in the anthropics/claude-plugins-official examples, with this frontmatter:

```markdown
---
description: Generate documentation for file
argument-hint: [source-file]
---
```